**`format!("{}/{}", call.mcp_server_name, call.name)` in an approval arm (Rust SDK)**

This expression joins two fields of the `AgentMcpToolUse` event in Claude Managed Agents (beta), the server name and the tool name, into one string. The string goes to your approval check together with `call.input`. In the Rust arm below, `approve` is your own check, `confirm` is your helper that sends `user_tool_confirmation`, `Event` stands for `BetaManagedAgentsStreamSessionEvents`, and `Permission` stands for `BetaManagedAgentsAgentEvaluatedPermission`.

```rust
Event::AgentMcpToolUse(call) if call.evaluated_permission == Some(Permission::Ask) => {
    let name = format!("{}/{}", call.mcp_server_name, call.name);
    confirm(&call.id, approve(&name, &call.input)).await?;
}
```